**Which keys control whether designs and slide decks get imported? We never set the design or slides keys, so I assume they're blocked.**

Unset keys don't block them. Claude Desktop on third-party (3P) imports designs and slide decks from a confirmed export file only if `artifactsEnabled` is `true`, and users then find them under **Artifacts**. To exclude designs, set `artifactsDesignEnabled` to `false`. To exclude decks, set `artifactsSlidesEnabled` to `false`. Leaving out either key lets that kind of content through.

One more condition applies while tasks are turned off: designs and decks are then imported only if Chat is on or users can run Code sessions on the device.